"Why keep a block with nothing in it?" asked a developer whose podcast show-notes generator streams replies from Claude Opus 5.6. Her stream parser assembled each reply and discarded any thinking block that arrived with empty text, so the history she resent was shorter than what Claude had returned.

On Claude models with preserved thinking, including Claude Opus 5.6, an assistant turn has to go back exactly as received: the whole `content` array of the response, in the original order. A thinking block with empty text belongs in that array. It is complete, because its `signature` field holds the reasoning in encrypted form.

Stream parsers are one place where this breaks. Serializers and filters are the others, so each deserves a check for dropped or reordered blocks. One exception applies: a turn that holds a `fallback` block follows its own separate rule.